A medical monitor is checking whether a draft lists every reason a participant might have to stop treatment. Anthropic's clinical-trial-protocol skill (GitHub repository anthropics/healthcare) gives her a checklist in protocol Section 7.1, Discontinuation of Study Intervention, with ten criteria:

1. Disease progression per protocol-defined criteria.
2. Unacceptable toxicity that meets the permanent discontinuation criteria.
3. Intercurrent illness, meaning an illness or condition preventing safe continuation.
4. Investigator decision on a safety concern.
5. Participant decision, where consent for the intervention is withdrawn but the participant agrees to follow-up.
6. A major protocol deviation requiring discontinuation.
7. Pregnancy detected during the study.
8. Persistent non-compliance with the intervention.
9. Death.
10. Sponsor decision, either study termination or the intervention being deemed unsafe.

She can compare the draft against these ten line by line. The skill's protocols are preliminary and require professional consultation.